Section 6.3 of the NIH-FDA clinical trial protocol template is titled "Measures to Minimize Bias: Randomization and Blinding." The template, an asset of the clinical-trial-protocol skill in Anthropic's anthropics/healthcare repository, calls here for a description or a table of how participants will be assigned to study groups, kept general enough that blinding or randomization is not compromised. Stating the ratio between intervention and placebo groups is allowed. The instruction text warns in capitals: "DO NOT include details that might compromise these strategies."